A robotics team lets Claude launch long simulation tests in worker threads. When their program hits an error and needs to quit, the threads keep going, and the developer has no way to signal them.

A Python async tool loop, which calls the Claude Messages API directly, runs slow tools in the background and ends each call that it stops. A shared `threading.Event` can make the work stoppable. Anthropic's tutorial shows this in its stand-in tool:

```python
import threading

stop = threading.Event()


def run_tests(package: str) -> str:
    if stop.wait(timeout=10):
        raise RuntimeError("The test run was stopped.")
    return f"{package}: 227 passed, 1 failed (test_login)"
```

The call `stop.wait(timeout=10)` plays the part of slow work by sleeping for 10 seconds. If the event is set, the function raises the `RuntimeError` instead of returning its fixed summary. The team's simulation code can check a shared event in the same way.